Moving past the first batch of groups from the Claude API's List Compliance Groups endpoint takes a token. An earlier response from `GET /v1/compliance/groups` supplies it in `next_page`, with a value such as `cGFnZV90b2tlbl9leGFtcGxlXzE3MzQ1Njc4OTA=`. Code should not decode that string or read meaning into it, since the format can change with no notice. The client sends it back in the optional `page` query parameter.